**I do contract work for two companies. One is on standard data retention and the other has Enterprise Frontier Safeguards ZDR. Can both adopt Claude Opus 5.6?**

Yes, both arrangements work with the model. Claude Opus 5.6 (`claude-opus-5-6`) requires 30-day data retention unless an organization is eligible to use it with zero data retention (ZDR). For the company on standard data retention, nothing changes. The company with Enterprise Frontier Safeguards ZDR can use Claude Opus 5.6 under that arrangement. The case to watch for is any other ZDR arrangement, known as Legacy ZDR, which doesn't cover the model for every organization. If either company calls the model through a cloud platform, the requirement applies there too, and retention might need to be turned on.